One request shape covers both a short string and an entire file when counting Claude tokens. For a file, read it into text first; a string is ready as it is. The text then becomes the `content` of a `user` message in `messages`, and the answer is read from `input_tokens`. The Claude API endpoint doing the work is `count_tokens`, shown here in the Anthropic Python SDK:

```python
from anthropic import Anthropic

client = Anthropic()
text = open("CLAUDE.md").read()
print(client.messages.count_tokens(
    model="claude-opus-5-6",
    messages=[{"role": "user", "content": text}],
).input_tokens)
```